The reconciliation skill in Anthropic's finance plugin includes trending guidance, which says to track the totals of reconciling items (open differences between a ledger balance and its comparison records) over time so that growing balances are spotted. It lists four checks. Compare total outstanding items with the prior period. Flag a total that exceeds the materiality threshold. Flag an item count that is growing period over period. Identify items that recur every period, since these may indicate a process issue.